**New projects experience transcripts aren't in my local session export. What am I missing?**

*I only query the local endpoints for this, using the Claude Compliance API.*

You're asking the wrong endpoint family. The Compliance API treats sessions in the new projects experience as remote sessions wherever they run, so their transcripts come from the remote session endpoints. Location doesn't change that classification.

The local session endpoints cover a different set: sessions on users' machines in Cowork, Claude Code, Claude Science, Claude for Microsoft 365, the Claude add-ins for Google Docs, Google Sheets, and Google Slides, and Claude in Chrome. Add the remote endpoints to your export. Like all content endpoints, they serve Claude Enterprise data only and require a Compliance Access Key with the relevant scope.